**One team blocked a vendor's host in their Claude Tag Bundle last week. Now a different team can't add an API key for that vendor and sees `credential_host_restricted`. Coincidence?**

The two are very likely connected. In the Claude Tag API (beta, Claude Enterprise only), adding a credential for a host returns `credential_host_restricted` when any of your Bundles blocks that host on port 443. The block doesn't have to be in the Bundle receiving the credential. A block entry also matches every port by default, so a plain block includes 443. List the domain entries of each Bundle to find it.

Credentials that already exist are handled differently. They follow the order of precedence: a channel's Bundles come ahead of its workspace's, and at the same level a block entry wins.